# Reading a Skill with the Anthropic Terraform Provider

Terraform uses data sources to read information about objects that already exist. The Anthropic Terraform provider, whose official source address is `anthropics/anthropic`, includes one named `anthropic_beta_skill` for reading a Skill. The provider is in public beta, and Anthropic warns that breaking changes may require updates to a configuration as development continues.

The schema of `anthropic_beta_skill` divides into values that a configuration may supply and values that it can only read. Three arguments can be supplied, and all three are optional: `betas`, `find_one_by` and `skill_id`. The last of these is a string holding the unique identifier for the skill. The format and length of these identifiers may change over time.

Six attributes are read-only: `created_at`, `display_name`, `id`, `latest_version_id`, `source` and `updated_at`. The `id` attribute carries the same meaning as `skill_id`, along with the same warning that its format and length may change. Both timestamps are strings in ISO 8601 form, with `created_at` recording when the skill was created and `updated_at` recording when it was last updated.

The `display_name` attribute is meant for people. It is a human-readable label that fits on a single line and holds at most 255 characters. A Skill always has one: when no display name is given at creation, the value is derived from the `name` field in the frontmatter of the Skill's SKILL.md file. Display names are not unique, so two Skills can carry the same label, and `id` is the attribute that tells them apart.